**Q: My plan was to step up gradually: Sonnet 3.5, then 3.7, then Sonnet 4. Sensible?**

None of those steps is available, because Claude Sonnet 3.5, Claude Sonnet 3.7 and Claude Sonnet 4 (also called Sonnet 4.0) are all retired. Sonnet 3.5 was retired on Oct 28, 2025, Sonnet 3.7 on Feb 19, 2026, and Sonnet 4 on Jun 15, 2026. The suggested replacement is the same for each of them: Claude Sonnet 5.6, with the model ID `claude-sonnet-5-6`. Go there directly from whichever version you are on.

The retirement statuses and dates hold for the Claude API, Claude Platform on AWS, Claude Models on Google Cloud (Anthropic managed) and Microsoft Foundry. If you run on Amazon Bedrock or Claude Models on Google Cloud (Google managed), those platforms set their own schedules.